**I always thought dedicated tools in a Claude API agent were only about security. Is there any reason to make one for something harmless, like asking the user a question?**

Yes, rendering is a reason of its own. Some actions benefit from custom UI, and those are candidates for a dedicated tool, one defined for a single action with typed arguments. Your harness, the code that handles Claude's tool calls, can use that action-specific hook to display the call properly. A bash tool supplies only an opaque command string.

Claude Code handles your exact example this way. It promotes question-asking to a tool, which lets it do three things: render the question as a modal, present options, and block the agent loop until the question is answered. Staleness checks and parallel scheduling are further reasons to promote an action.